**Q: I redo the same status roundup every week, and my related tasks are scattered everywhere. Does Claude Cowork have anything for either problem?**

There is a feature for each. Scheduled tasks handle the repetition: a scheduled task in Claude Cowork can run automatically on a cadence of your choosing, and it can also run on demand. Your roundup could be set to recur weekly and still be triggered whenever you need a fresh copy.

Projects handle the scatter. A project groups related tasks into a workspace, and each workspace has its own files, context, and memory. Everything tied to one client or one reporting effort can then sit together in a single project.